**Q: I just installed Claude for Manufacturing. Will I have to type in our labor and margin rates every time I ask it for a quote?**

No. The plugin's quote-build skill, which builds a line-by-line cost basis for make-to-order quotes, resolves labor, burden and margin rates from what is already on file. It does not ask for them on each run. The values get there through the `onboarding` skill, which captures the actual rates and not a pointer to the person who holds them. The skill's cost-buildup reference acknowledges that these rates are commercially sensitive, and the real numbers are captured anyway. If a required rate turns out not to be on file, the cost line that needs it is blocked.